**I've shipped a few Zoom Meeting SDK apps on macOS. I recall the Zoom plugin linking delegate ordering problems to recording and webinars. Am I remembering that properly?**

You are merging two separate items. The macOS Lifecycle Workflow reference in the Zoom plugin, found in Anthropic's knowledge-work-plugins repository, ties delegate/controller ordering issues to custom UI mode of the Zoom Meeting SDK. Its wording is "Delegate/controller ordering issues in custom UI mode."

Recording and webinar belong to a different entry on the same list of failure domains: "Feature-level permission or role mismatch (recording, breakout, webinar)." That entry names three features, with breakout alongside the two you remembered, and the problem it describes is a mismatched permission or role rather than ordering.